**Q: My app threw away an advisor tool response before logging it. Can I pull the advisor's guidance back from Anthropic's servers later?**

No stored copy exists to pull. The advisor tool (beta) keeps nothing server-side once the response has been sent. On the Messages API, the advisor model's output travels inside the API response as an `advisor_tool_result` block, after which the executor, the faster model doing the task, carries on with the advice. If you want a record of that output, save it from the response when it arrives.

The advisor tool is also eligible for zero data retention, subject to restrictions on Covered Models. Those models, such as Claude Opus 5.6, need 30-day data retention unless your organization qualifies to use them with zero data retention, including when one acts as the advisor.